A developer estimating savings for a product-description generator types per-token prices into a spreadsheet from memory of a planning meeting last year. The totals look precise, but he has no idea whether the rates still apply.

The `/claude-api cost-optimize` workflow for the Claude API rules this out. Before any saving is sized, two pages must be fetched: Anthropic's Pricing page and the platform guide "Optimizing for cost and intelligence". Per-model prices always come from the live Pricing page, never from remembered rates.

The fetch is a required step because per-model figures live on those pages and change with each model release. The published measurements are directional rather than guarantees, and measuring on the project itself is what makes a number true for it. His report should list the pages fetched, with dates, among its opening assumptions.